**Q: Getting repeated 401s on Anthropic API calls behind the self-hosted Agent Proxy. I added `*.anthropic.com` to our Claude Tag bundle to be safe. Related?**

It can be. With the self-hosted Agent Proxy (public beta) for Claude Code sessions, the Anthropic API's host, `api.anthropic.com`, should stay out of the allowed domains and credentials in your Claude Tag bundles, the named sets of access such as connectors and allowed domains. A wildcard like `*.anthropic.com` counts as including it. When the host is covered by a bundle either way, requests to it can fail with repeated 401s.

Remove the wildcard, then check your other bundles, both their allowed domains and their credentials, for `api.anthropic.com` or any wildcard that matches it.